**Keeping a file available across several Claude conversations**

Suppose you expect to refer to the same style guide in many conversations with Claude. Uploading it to an individual chat is one option, but Claude also has a destination built for persistent reference across conversations: a project's Files section. Put the file there when it should serve as lasting reference material, and attach it in a chat when you're working with it in that chat.